An already-archived memory store in Claude Managed Agents (beta) responds differently to two operations. Archiving it again emits no webhook at all. Deleting it emits `memory_store.deleted`. The deletion cascades to the store's memories and memory versions without per-memory events, so that one event is the signal for all of them. Handle it as final, because there is no object left to fetch.